A reporter covering the courts is on deadline with a story that turns on an appellate ruling. She wants a quick overview first, then the paragraphs of the opinion that deal with her issue, and finally the document itself for her editor.

Each of those is something the Descrybe Connector can retrieve. The connector belongs to Descrybe Legal Engine, a plugin in the Claude marketplace, and gives Claude access to legal research tools for U.S. primary law. It can retrieve case summaries, case PDFs and focused opinion passages. The listing's tools include `get_case_summary`, `get_case_pdf`, `get_case_passages` and `get_case_details`.

Once the connector is added to Claude, the reporter can ask for the summary to orient herself, the focused passages for her issue, and the PDF to send to her editor.